A user who links an external service to Claude is letting Claude read the data there and, for some services, change it. The grant is limited to what that particular connector needs, and it is not all-or-nothing: each application's menu lets the user switch single permissions on or off. This arrangement for Claude's connectors is known as scoped access.